**Q: Campaign's set up in XO Medtech, no outreach started. Which skill in the Claude plugin helps me choose who to contact first?**

Use `plan-outreach-sequence`. This skill in the XO Medtech plugin for Claude picks a segment of companies and contacts within an XO Medtech campaign, then drafts the first outreach emails for them. Those emails are drafted for review.

It is meant for when you want to start outreach on a campaign or plan who to contact next, so it suits both a campaign with no outreach yet and one where you are deciding on the next group. Approving a contact's outreach email and sending the record to your CRM is handled by a different skill in the plugin, `push-approved-to-crm`.